An activity indicator in a TypeScript Agent SDK app should reflect the session's work, and some tasks fall outside it. Claude Code runs certain tasks for its own operation, and live-update watchers belong in the same group whether or not the user requested them. Such tasks should be excluded from the indicator. Agent SDK v0.3.247 and later flag them on task messages by setting the `ambient` field to `true`.

```typescript
const activeTasks = new Set<string>();

if (
  message.type === "system" &&
  message.subtype === "task_started" &&
  message.ambient !== true
) {
  activeTasks.add(message.task_id);
}
```